When a service account authenticates through federation, the workspace-scoped permissions that it can be granted depend on the role it holds in that workspace. That same role also decides which actions are open to the service account there. In the Claude API, the role is the `workspace_role` value sent to the beta Create Service Account Workspace Member endpoint, `POST /v1/organizations/workspaces/{workspace_id}/service_accounts`.